**From assertion axes to FHIR status fields in clinical-note-extract**

The clinical-note-extract skill, part of the healthcare plugin in Anthropic's anthropics/healthcare GitHub repository, pulls structured values out of clinical notes against a schema that the user defines. For fields marked as findings, each record also carries an assertion on three independent axes: `presence` (present, absent or possible), `temporality` (current, historical or hypothetical) and `experiencer` (patient, family_member or other).

By default the skill delivers these results as flat records. FHIR resources are an optional alternative, and the skill instructs Claude to propose them when the user names FHIR as the target format.

Conversion to FHIR involves no model call. It is a deterministic transform applied to records that have already been through the skill's validation pass, and this is possible because the three assertion axes line up directly with FHIR structures.

Two of the axes fill status fields on the `Condition` resource. Whether a finding is affirmed, denied or uncertain determines `Condition.verificationStatus`:

| `presence` | `Condition.verificationStatus` |
|---|---|
| `present` | `confirmed` |
| `possible` | `unconfirmed` |
| `absent` | `refuted` |

When the finding applies in time determines `Condition.clinicalStatus`:

| `temporality` | `Condition.clinicalStatus` |
|---|---|
| `current` | `active` |
| `historical` | `inactive` |

Since the axes are independent, the two status fields are set separately. A finding that the note affirms for the patient but places in the past has `presence: present` and `temporality: historical`, so its `Condition` is `confirmed` for verification and `inactive` for clinical status.